# Test Plan: A Client for Managed Agents Workflow Run Events

This plan exercises a client for Claude Managed Agents (beta, header `managed-agents-2026-04-01`) that displays workflow runs, the background executions of agent-written programs that coordinate many agents. Phases are the named stages of a run.

**Setup.** Feed fixtures through the path that handles the session's event stream, which is the primary thread's stream. Replay them through the path that lists the session's events, since run events are returned there too. No webhook fixtures are needed, because run events trigger no webhooks.

| # | Fixture | Expected behavior |
| --- | --- | --- |
| 1 | The run starts before the budget is reached. | The display shows running, one of the three states along with idle and ended. |
| 2 | The agent starts the run after the session's budget is reached. | The run begins idle, and the client accepts that as a first state. |
| 3 | `workflow_run.status_idle` arrives mid-run. | The display shows a pause and names no cause, as the event gives none. |
| 4 | An interrupt pauses the run and no idle event follows. | The client doesn't block waiting for one. |
| 5 | `workflow_run.created` has `"phases": []`. | The run renders with no progress rows. |
| 6 | A run or phase `description` is null. | The description is omitted. |
| 7 | The run's `name` repeats the user's words, or the server assigned it. | The name is displayed as received. |
| 8 | Two phases are open together. | Both are shown. |
| 9 | A phase absent from `phases` starts. | A fallback label is used. |
| 10 | A listed phase never starts, and the run completes. | The run is marked ended. |

Cases 8 to 10 exist because the usual pattern carries no API guarantee: phases running singly, in the order of `phases`, each at most once.